# `a settings change wasn't saved` and `couldn't turn on <plugin>` in Claude Code

These two Claude Code messages share one fix. Make `~/.claude/settings.json` writable, make the project's `.claude/settings.local.json` writable as well, and then make the change again. In the second message, `<plugin>` stands for the name of the plugin you tried to turn on. Two cases need a different repair. If another tool generates the settings file, treat it as a change that is lost in new sessions. If a file isn't valid, fix it as a broken settings file.